After a month of client work, WordPress consultant Elise has a sidebar full of finished conversations in the Claude Desktop Code tab. She wants them out of the way.

Archiving does that. She hovers over a session in the sidebar, opens its menu, and selects **Archive**, and the session moves to her archived sessions.

Sessions that have a worktree, an isolated Git copy of the project, need care first, because work in the worktree can be lost on archiving. Files that Git ignores, such as `.env`, don't count as changes, so Desktop can delete the worktree; Elise copies any she needs to a folder outside it beforehand. If Desktop asks about uncommitted changes, **Archive anyway** discards them, while canceling lets her commit them.